**A conversation about a short-lived workspace**

Two engineers were planning a trial of Claude Managed Agents on the Claude API, built and later removed with the beta `anthropics/anthropic` Terraform provider.

"One root module for the workspace and the agents, one apply," the first proposed.

"That won't work," her colleague said. "Sign-in happens before planning, and the credential fixes the workspace. A workspace that doesn't exist yet can't be the one the provider signed in to. We need a configuration that creates it and a second that holds the agents."

"How does the second one get into the new workspace?"

"At a terminal, run `ant auth login --profile <new name> --workspace-id <id>`. The alternative is a federation rule for that workspace, created by the first configuration. A rule alone isn't sufficient, though. Its service account has to be added to the workspace through `anthropic_workspace_service_account`, also in the first configuration. Either way we set `workspace_id` in the second provider block, so a credential for some other workspace makes the provider stop."

"And at the end, `terraform destroy` twice?"

"Expect an extra step. `deletion_protection` starts switched on, and destroying a protected resource fails, as does replacing one. Turning it off takes its own apply before the destroy. Not every type has the setting, so we shouldn't assume it will catch a mistake."

"What's lost for good?"

"Destroying an `anthropic_skill` takes every version with it. Destroying the `anthropic_workspace` archives it for good and ends its API keys, so anything still calling with those keys has to move first. We show the plan to the owner and get agreement before each of those steps."